**What outcome categories can I pick from when closing a matter in the litigation-legal plugin, and what detail goes with each?**

The matter-close skill in Anthropic's claude-for-legal repository offers seven resolution types, each with its own details:

- `settled`: the counterparty, dollar amount and structural terms.
- `dismissed`: whether with or without prejudice, and by what mechanism.
- `judgment-for-us`: the stage reached and the appeal exposure.
- `judgment-against-us`: the stage, the appeal status and the exposure that has crystallized.
- `withdrawn`: withdrawal by the counterparty, and the circumstances.
- `consolidated`: the matter was merged into another one, so the parent matter's slug (its identifier) is provided.
- `other`: an explanation is given.

The chosen type becomes the `outcome` value in the matter log, `_log.yaml`.